To find out which of an organization's monitored applications are degraded, the Zscaler plugin for Claude relies on data from ZDX (digital experience). One route examines one or several applications through ZDX scores, metrics and breakdowns of affected users; this is the `zdx-analyze-application-health` skill. A second route is a slash command that analyzes organization-wide application health from ZDX scores and metrics, and it is invoked as `/app-health`.